**`tools`, `tool_use` and `tool_result` in the Messages API**

Three names describe the custom tool cycle in the Claude Messages API. `tools` is the top-level request parameter where custom tools are defined. `tool_use` blocks appear in Claude's response and represent its calls. `tool_result` blocks carry the results back in the next request. A definition placed in `tools` has this form:

```json
{
  "name": "get_weather",
  "description": "Get the current weather in a given location",
  "input_schema": {
    "type": "object",
    "properties": {"location": {"type": "string"}},
    "required": ["location"]
  }
}
```

Custom tools are available on every Claude model.